**Q: What does a scroll request from Claude contain, and which parts can be missing?**

The `scroll` member of the computer use toolset (`computer_toolset_20260801`) needs two values. `scroll_direction` is one of `"up"`, `"down"`, `"left"` or `"right"`. `scroll_amount` is a number of scroll-wheel clicks, so don't treat it as a pixel distance.

```json
{
  "coordinate": [500, 400],
  "scroll_direction": "down",
  "scroll_amount": 3
}
```

This input means three wheel clicks downward at `[500, 400]`. Two fields may be left out. Without `coordinate`, scroll at the cursor's current position. The `text` field, when present, lists modifier keys to hold only during that scroll.